**Surely tools are opt-in? My Claude Managed Agents config has the shortest possible toolset entry, and I expect nothing risky to be active.**

That expectation is backwards. The bare entry `{ "type": "agent_toolset_20260401" }` enables all eight built-in tools: `bash`, `read`, `write`, `edit`, `glob`, `grep`, `web_fetch` and `web_search`. The last two give the agent web access.

Start with the web tools off by naming both explicitly in `configs`, the list of per-tool overrides:

```json
{
  "type": "agent_toolset_20260401",
  "configs": [
    { "name": "web_fetch", "enabled": false },
    { "name": "web_search", "enabled": false }
  ]
}
```

When a job does need to find pages or read a URL, change `enabled` to `true` on that one tool and leave the other disabled.